A separate organization, rather than a third workspace, is the place for a company's own Claude usage if the company offers zero data retention (ZDR) to its customers and plans to adopt Enterprise Frontier Safeguards. Choosing it at the outset means the company moves that traffic a single time. A new organization might start without Legacy ZDR, so the company plans the setup with its Anthropic account team before creating the organization.